**Publishing an MCP server that has no package**

A Model Context Protocol (MCP) server reachable only at a publicly accessible URL can be listed in the MCP Registry without a package. The generated template does not reflect this, because `mcp-publisher init` still writes a `packages` array into `server.json`. Take that array out and put one describing the endpoint in its place, named `remotes`:

```json
"remotes": [
  {
    "type": "streamable-http",
    "url": "https://weather.example.com/mcp"
  }
]
```

The Registry is in preview, so data resets or breaking changes may happen before general availability.